**Q: Our company has a very particular way of saying sorry to customers, and I'm honestly not sure I could describe it in a prompt. How do I get Claude Cowork's incident reviews to sound like us?**

Give Claude an example to match. Pick a past incident review you were proud of and drop it into the working folder, which is the folder you gave Claude access to in the Claude desktop app and where your postmortem template lives. Claude Cowork then matches the structure of that review and the apology tone your brand uses when it drafts the new one.